**Existing managed agent tool settings need no `type` field**

A Claude Managed Agents request written with just `name`, `enabled`, and `permission_policy` for each tool remains valid after the August 19, 2026 update. The `name` field says which tool an entry configures, and `type` may be left out.

```json
{"name": "web_fetch", "enabled": false}
```

Developers using a typed SDK see a different change: entries are now per-tool types. These rules describe the `configs` array of `agent_toolset_20260401`.